An event-planning platform has accumulated many sets of agent notes, one for each conference. The developer is building an internal dashboard to browse and tidy them, and she has started tracking creation dates in her own spreadsheet.

Claude Managed Agents memory stores (public beta), the workspace-scoped text collections that hold those notes across sessions, can be managed through the API. Besides `create`, stores support `retrieve`, `update`, `list`, `delete` and `archive`, found in Python under `client.beta.memory_stores`.

The `list` operation replaces the spreadsheet. It accepts `created_at_gte` and `created_at_lte`, which bound the results by creation time, so she can show the stores made during one season. It also accepts `include_archived` for views that should cover archived stores. From the results, the dashboard can retrieve one store, update it, archive it or delete it.